**Q: We track open deals with dollar values in our CRM. Growth-pulse can count those as revenue, can't it?**

It is told not to. The growth-pulse skill in Anthropic's Small Business plugin warns Claude against reporting CRM forecast value as revenue. The principle, in the skill's words, is "Deal values are hopes; invoices are facts." The value attached to a deal in a CRM is a forecast, while an invoice counts as fact. Claude is instructed to label which is which, so an owner reading the growth report can tell forecast deal value apart from invoiced revenue.